**`agent.spawn` event for Claude Code mods**

`agent.spawn` fires before an agent team teammate starts and before most subagents start. A mod's hook for this event can choose the starting agent's model by passing `next` a copy of the event `e` with `model` set. A fork is the exception, because it keeps its parent's model.

```js
next({ ...e, model })
```